Every data entry, modification and deletion is to be logged with a user ID and timestamp, in audit trails that comply with 21 CFR Part 11. Other electronic safeguards are encryption in storage and transmission, secure password-protected servers, role-based access with unique user IDs, and automated backups with a disaster recovery plan. Physical records stay locked away, open only to authorized site personnel. These measures are the data security requirements that Anthropic's clinical-trial-protocol skill (`anthropics/life-sciences`) lists for a study protocol.